**The security-guidance plugin's code as a hooks example**

`plugins/security-guidance`, a directory in the `anthropics/claude-plugins-official` GitHub repository, holds the code of Claude Code's security-guidance plugin. The plugin reviews Claude's code changes for vulnerabilities and consists entirely of hooks, which run code at specific points in Claude's loop. For people who build their own hooks, it is a working example of running a separate model call from a hook and feeding the result back to the session.